**Too many tools, or tools on a remote server**

Two situations come up as a Claude API integration grows. In one, the tool count reaches the thousands, and Claude needs to find and load the relevant ones as required; the tool search tool does this. In the other, you want Messages API requests to reach a remote MCP (Model Context Protocol) server without running a client for it; the MCP connector does that. Each is a server tool, run on Anthropic's side without handler code from you.